**Q: My back end authenticates to Claude Platform OAuth with a signed JWT, so I assumed PKCE was optional. Can I skip it?**

No. Claude Platform OAuth (beta) requires PKCE, the standard in RFC 7636, on every authorization request, and the method has to be `S256`. Authenticating your app with a JWT doesn't exempt you. Leaving out the PKCE challenge counts as a missing required parameter and gets an `invalid_request` error. PKCE matters again when you exchange the authorization code at the token endpoint: if the code doesn't match the `code_verifier` you send, `auth.claude.com` answers with `invalid_grant`, and that mismatch uses up the code.